**Q: I'm new to Zoom development and stuck on error 3712 in the web Meeting SDK. Is there a checklist I can work through?**

There is. Error 3712 (SIGNATURE_INVALID) means signature verification failed, and the Zoom plugin's Meeting SDK Web reference, in Anthropic's knowledge-work-plugins repository, lists four debug steps:

1. Verify your SDK Key and SDK Secret in the Zoom Marketplace.
2. Check your signature generation code. The algorithm must be HS256, and a missing or incorrect `appKey` field is a listed cause.
3. Make sure your server's time is accurate through NTP sync, since clock skew between your server and Zoom can trigger this error.
4. Test with Zoom's official auth-endpoint-sample, found at https://github.com/zoom/meetingsdk-auth-endpoint-sample.